# Worked Example: A Spanish Prompt by Dictation in Claude for Android

Marta uses Claude for Android and wants ideas for a weekend hike. She would rather speak than type, so she turns to dictation, the feature that converts a spoken prompt into text. The same steps work in Claude for iOS.

**Switching the language.** Her dictation language is English, and today she wants Spanish, which is supported in beta like every language other than English. She opens the side menu and taps the gear to open Settings; her initials or photo may serve that purpose instead of a gear. From there she taps "Voice and dictation," then "Language" under Dictation, and chooses Spanish.

**A false start.** In a new chat, Marta taps the microphone icon at the right side of the chat input field and begins talking. Halfway through she realizes that she named the wrong town. She taps the "X" icon, which cancels the prompt, and nothing is sent.

**The second attempt.** She taps the microphone again, dictates the corrected request, and this time taps the arrow icon to send it.

**What remains afterward.** Under the default behavior, Anthropic deletes the audio recording after converting her speech to text. Her prompt is kept, saved as text in her chat history.

**A possible follow-up.** After dictation in some languages, Anthropic may ask the person how it went, so a question of that kind would not be unusual for someone who dictates on mobile.